**Which address edits an agent through Google Cloud**

To modify a Managed Agents agent (beta) by way of Google Cloud (Anthropic managed), the request is pointed at `claude.googleapis.com` and not at `api.anthropic.com`. The path runs through the project, the `global` location and the workspace before it reaches the agent:

```
https://claude.googleapis.com/v1/projects/$ANTHROPIC_GOOGLE_CLOUD_PROJECT/locations/global/workspaces/$ANTHROPIC_GOOGLE_CLOUD_WORKSPACE_ID/invoke/v1/agents/$AGENT_ID
```

A POST to that URL is the Google Cloud form of Update Agent.